# Two kinds of credits on paid Claude plans and their refund rules

Paid Claude plans involve two kinds of credits that follow different rules when a plan changes or ends. *Usage credits* are credits that a user purchases. *Monthly API credits* are credits that are claimed on a Max, Ultra, or Team plan.

## Usage credits

A usage credit purchase is non-refundable by default, and neither cancelling the subscription nor deleting the account changes that. Two exceptions apply: local law may give a refund right for unused credits, and cases of fraud are also excepted. An eligible user asks through the "Claude Refund Request" option in the support messenger.

Certain account transitions also return the money for credits bought directly from Anthropic. Such credits are refunded when the user upgrades to a Team plan in place, when the personal account moves to an organization (for example, with Bring what you can), when the user closes it with Start fresh, and when the account closes at a domain claim deadline. Credits that have already been used are never refunded in any of these cases.

## Monthly API credits

When a Max, Ultra, or Team plan on which monthly API credits were claimed is refunded, no new credits are issued. Credits already in hand can still be spent until they expire, and they can't be refunded.

An upgrade to Team affects these credits as well. For a user who claimed monthly API credits on a Max or Ultra plan, the Max/Ultra link ends with the upgrade. The team's credits must then be claimed by a Team Owner or Primary Owner, which becomes possible once the Team plan has been active for seven days.